Mei manages facilities for a company with several Slack workspaces. In a channel that spans two of them, she asks Claude to summarize maintenance requests and gets: "This channel is shared across multiple workspaces, and Claude can't verify whether it includes guests, so Claude can't respond here." She is puzzled, because she doesn't remember inviting any guests.

The message doesn't say guests were found; it says Claude can't verify. Claude Tag, the Claude app for Slack, is restricted by default in channels that include Slack guest accounts. Where guest access is restricted, this may be the first message a person sees in a Slack Enterprise Grid channel that spans more than one workspace.

Mei can move the conversation to an internal channel that belongs to a single workspace, or to a DM, and mention `@Claude` there.